A utility company's outage-and-billing chatbot carries three leftovers from its Claude Opus 4.8 days: a thinking setting that has since been retired, a pair of rules that contradict each other, and a home-made section where the model is told to work things out before replying. After the move to Claude Opus 5, reviewers flag too many wrong resolutions.

These leftovers match three patterns that Anthropic measured in August 2026 on 44 support tickets with deterministic grading. On Claude Opus 5, removing the retired thinking setting, the contradictory rules, and the hand-rolled scratchpad each restored 7 to 11 points of accuracy. Each pattern was tested in its own system prompt, so the gains were measured separately and not as a sum.

A prompt audit is the fix: strip out each leftover, resolve the conflicting rules, and rescore a graded sample of tickets on Claude Opus 5.